When a bootstrap server returns a URL on a different origin from `bootstrapUrl`, Claude Desktop on third-party (3P) deployments discards it for certain keys. There are two ways around the restriction: configure `bootstrapOidc`, which removes the limit, or supply the URL through the Enterprise Admin Console, an MDM profile or the local configuration file, where the same-origin rule does not apply. The keys that enforce this check are labeled "Origin-pinned".